Part 0 of the cold-start interview in the ai-governance-legal plugin is titled "Who's using this, and what's connected." The cold-start interview is the plugin's setup conversation, defined in the `cold-start-interview` skill in Anthropic's claude-for-legal repository. Part 0 is placed ahead of the questions about AI governance specifics. The skill describes its questions as quick and says of them: "These shape how the plugin works, not what it can do."